Knowing which cloud an agent runs on isn't enough to tell whether a model such as Claude Fable 5.2 can show progress updates, the short notes between tool calls that are in beta on the Messages API. The variant matters too. Nine models are supported on Amazon Bedrock (bedrock-runtime), but the count drops to five on Amazon Bedrock. Likewise, nine are supported on Microsoft Foundry (hosted on Anthropic) and only three on Microsoft Foundry (hosted on Azure). Claude Fable 5.2 is in the larger group in both cases.